**`platform_agent_created`, `platform_agent_archived` and `platform_agent_deleted`**

`platform_agent_created`, `platform_agent_archived` and `platform_agent_deleted` are compliance activity types that the Claude API returns from `GET /v1/compliance/activities`. In that order, they record that an agent was created on the API platform, archived on it, or deleted from it. All three identify the agent through an `agent_id` string, whose values look like `agent_01HX...`. A partial record:

```json
{
  "type": "platform_agent_archived",
  "agent_id": "agent_01HX..."
}
```